Suppose someone shares a Claude chat after ten messages and then sends five more. People who open the link see the first ten messages and any artifacts among them, while the five later messages stay private by default. The moment of sharing sets the dividing line, because the link leads to a chat snapshot of everything sent up to that point. The later messages are added if the person unshares the chat and then shares it a second time.